More time for customer conversations is the benefit that a Salesforce executive attributed to Anthropic's plugin for sellers. In her account, sellers can begin the day with pipeline review finished and account history in place, and the saved time returns to talking with customers. The speaker was Alexa Vignone, Salesforce's President and Chief Revenue Officer, describing Salesforce in Claude.